**`web_search` and `web_fetch` under `limited` networking**

`web_search` finds pages and `web_fetch` reads a URL, and both are tools in the Claude Managed Agents prebuilt toolset `agent_toolset_20260401`. When the environment uses `limited` networking, they are restricted to the hosts in `allowed_hosts`. If that list names no hosts, the tools return no page or search result even though they are enabled. The remedy is to add the sites that they must reach to the environment's `allowed_hosts`.